An automated cost rule at a furniture-design studio flagged an AWS KMS key as unused and queued it for removal. That key encrypts the Amazon S3 bucket behind the studio's product-description generator, which is customer-owned storage for Enterprise Frontier Safeguards (EFS), in beta on Claude Platform.

The repair depends on the key's state:

- **Disabled:** enable it again.
- **Scheduled for deletion:** cancel the deletion, then enable the key. Canceling alone isn't enough, because AWS leaves the key disabled.

The studio's key is in the second state, so there is a deadline. The waiting period chosen when the deletion was scheduled runs 7 to 30 days, and the cancellation has to happen before it ends. After that, AWS KMS deletes the key, and nobody can read what it encrypted.